**One send helper for messages, tool output and approvals**

Messages, custom tool output and approval decisions all reach a Claude Managed Agents session by the same route, so a cURL-based client for the beta can reuse one function and change only the event object it passes in:

```bash
send_event() {
  curl -X POST "https://api.anthropic.com/v1/sessions/$SESSION_ID/events" \
    -H "Content-Type: application/json" \
    -H "x-api-key: $ANTHROPIC_API_KEY" \
    -H "anthropic-version: 2026-10-21" \
    -H "anthropic-beta: managed-agents-2026-04-01" \
    -d "{\"events\": [$1]}"
}

send_event '{"type": "user.message", "content": [{"type": "text", "text": "Review the auth module for security issues"}]}'
```

A `user.custom_tool_result` or `user.tool_confirmation` object travels through the same function, because `POST /v1/sessions/$SESSION_ID/events` accepts each of these types in its `events` array.